A platform engineer named Tobias generates two descriptions of his team's hosted Model Context Protocol (MCP) server: one for the MCP Registry and one for clients to read before connecting. He expects to write a large mapping layer that renames every field.

Much of that translation should be unnecessary. SEP-2127 (created 2026-01-21) introduced MCP Server Cards, static documents that describe remote MCP servers. Where a card and the Registry's `server.json` cover the same concepts, such as identity, documentation and remote endpoints, they use compatible metadata and field names where practical. The stated reason is to reduce needless translation.

Tobias can feed the shared values into both outputs, but he should not treat the formats as identical. They serve different consumers, compatibility applies only where practical, and each owner can evolve its schema independently, so he keeps checking each output against its own schema.